To let people log in to an app or website with a Claude account, the app first sends the user to Claude. A code is returned, which the app trades for an ID token. The app then looks up the person's account, or creates it for a new user. In Sign in with Claude, which is in beta, this sequence runs on every click of the Claude sign-in button that the developer adds to the login page.